Halfway through reworking a wedding-planning assistant, a developer has edited three files, added `memory_stores/vendors.yaml`, and forgotten which paths to pass to the CLI.

No paths are needed. Run with no arguments, `ant apply` reconciles every file tracked in `claude-lock.json`, the lockfile that maps files to Claude API resources:

```bash
ant apply
```

At a terminal, the command also lists untracked resource files under the lockfile's directory and offers to add them, which is how the new vendors file gets picked up.

One of the edits removed a field. `ant apply` clears a deleted field on the resource only if the API allows that field to be cleared. A field the API cannot clear keeps its current value, and so does a field the file never set. Answering `d` at the prompt shows a field-by-field diff of each update before approval.